**Should you wipe `data/` after tunnel setup fails?**

Leave the directory in place. After an unsuccessful attempt to create certificates with a setup token (the Owner's token that lets setup add a CA to a Claude Enterprise MCP tunnel), `data/` stays, and setup retains a CA that it finds there. Fix whatever caused the error, then repeat the Docker Compose setup command from the deployment directory. To tell whether the new attempt passed, read the last line of the log, which should be `init completed successfully`.